**When Claude Code handles your clicks and scrolling itself**

If dragging across text produces Claude Code's own selection instead of the terminal's, and the wheel scrolls the conversation inside the app, the CLI's fullscreen rendering is capturing mouse events. Fullscreen rendering is a research preview. People who want flicker-free drawing but find that this handling interferes with how they work don't have to give up the renderer, since turning off mouse capture leaves the flicker-free rendering on.